**The Claude Code Base Action and its mirror repository**

The Claude Code Base Action is a GitHub Action that runs Claude Code inside GitHub Actions workflows. Its README presents it as a way to build any custom workflow on top of Claude Code. For simply tagging @claude in issues and pull requests out of the box, the README points to the Claude Code action and GitHub app at anthropics/claude-code-action.

The Base Action's files sit in the `base-action` directory of the GitHub repository anthropics/claude-code-action. They also appear in a second repository, which is a mirror, meaning a copy of content held in another repository. The file `base-action/MIRROR_DISCLAIMER.md` explains the relationship under the heading "This is a Mirror Repository":

> This repository is an automated mirror of the `base-action` directory from anthropics/claude-code-action.

The sentence identifies the mirroring as automated and names one directory, `base-action`, as the content being mirrored.

The disclaimer then gives a rule for contributors, set in bold: "Do not submit PRs or issues to this repository." Contributions belong in the main repository, anthropics/claude-code-action, and the disclaimer links to three places there:

- Issues are reported at https://github.com/anthropics/claude-code-action/issues.
- Pull requests are submitted at https://github.com/anthropics/claude-code-action/pulls.
- Documentation is viewed at https://github.com/anthropics/claude-code-action#readme.